**Review checklist: does a generated app match the Canopy build plan?**

These questions compare an agent-built app with the Canopy build plan, the specification for a JIRA-like project management app in Anthropic's archived riv2025-long-horizon-coding-agent-demo repository.

**Does `@canopy/shared` resolve from `frontend/` and `backend/`?** It should, provided the root `package.json` defines workspaces as in the plan's example, and both packages declare `"@canopy/shared": "workspace:*"`.

```json
{
  "name": "canopy",
  "private": true,
  "workspaces": ["shared", "backend", "frontend", "infrastructure", "e2e"]
}
```

**Are statuses mapped to the right categories?** Three categories exist: To Do (not started), In Progress (actively being done) and Done (complete). Of the four default statuses, To Do, In Progress and Done match their namesake categories, and In Review counts as In Progress.

**Do stories, tasks and bugs behave as defined?** All three link to a parent epic and can have sub-tasks. Stories are user-facing features or requirements ("As a user, I want X so that Y") estimated in story points. Tasks are technical work items estimated in story points or time. Bugs are defects, often urgent or high priority, shown in red/terracotta.

**Is the performance guidance followed?** Look for React Query caching, background refetching and optimistic updates, pagination of large lists if needed, react-window virtualization for backlogs over 100 items, a 200ms search debounce, memoized sprint velocity and lazy-loaded charts.

**Were screenshots taken the prescribed way?** After `mkdir -p` on the issue's folder, and with the dev server running, the agent uses this Playwright CLI command, optionally with `--viewport-size="1280,900"` or `--full-page`, and views the `.png` with the Read tool.

```bash
npx playwright screenshot http://localhost:6174 screenshots/issue-$ISSUE_NUMBER/<name>-<hash>.png
```